**What is "Google Business Profile by Markifact"? I came across the name while browsing on claude.com.**

Google Business Profile by Markifact is a plugin listed in the Claude marketplace on claude.com. It lets you manage the reviews, posts and profiles of a Google Business Profile from within Claude. The listing's opening line sums up the scope: "Manage reviews, posts and profiles in Claude." The underlying tool is described there as Markifact's Google Business Profile MCP, and Markifact is the company named in the plugin's title. The listing's address is https://claude.com/marketplace/plugins/google-business-profile-by-markifact.